An in-house litigation counsel receives a long list of documents that outside counsel plans to withhold as privileged, and she wants her time to go to the hard entries. The privilege-log-review skill in Anthropic's claude-for-legal litigation-legal plugin does a first pass over such a privilege log and sorts each entry into one of three states:

- **Confidently privileged (✅):** keep the designation, with no flag.
- **Uncertain (✅ + ⚠️):** keep the designation and flag it for the attorney.
- **Confidently not privileged (❌):** recommend removing the designation and record the assessment.

She runs `/privilege-log-review` with the log file or document set. The skill handles the obvious entries at both ends so that her attention goes to those that need thought. It is only a first pass: she reviews every flag, and she remains responsible for the log.